An eligible organization that decides to bring its own key for encrypting certain stored Claude data has a request to make: it contacts its Anthropic account team to have the feature turned on. Organizations that don't want the feature have no such step, because it is optional. Its name is customer-managed encryption keys (CMEK), and the key it uses is held in the customer's own cloud key service.